A property management company built a tenant-request assistant on self-hosted Claude Managed Agents, and its staff sign in with Google accounts. The operator assumes that a valid token proves the caller works for the company. That assumption is wrong for Google, GitHub Actions, and any other identity provider that uses one `issuer_url` for all its customers: outsiders can obtain valid tokens from the same issuer. The `roles` entries are then the only barrier.

This matters when upgrading from 0.17.0 or earlier. The new release won't start with certain unsafe entries, but its check misses some, so a clean startup doesn't show that the entries are safe. The operator should edit the provider's issuer entry so that it follows the rules for providers that other organizations share, making the change in the new release's files.